**I added `$e->getPrevious()->getMessage()` to my Claude connection handler in PHP. Safe to ship?**

Add a null check first. In the Anthropic PHP SDK, calling `getPrevious()` on `Anthropic\Core\Exceptions\APIConnectionException` is the right way to learn why a connection failed or timed out, because it returns the underlying exception. It returns `null` when there isn't one, and your chained call would then break.

```php
try {
    $message = $client->messages->create(
        maxTokens: 1024,
        messages: [['role' => 'user', 'content' => 'Hello, Claude']],
        model: Model::CLAUDE_OPUS_5_6,
    );
} catch (\Anthropic\Core\Exceptions\APIConnectionException $e) {
    $cause = $e->getPrevious();
    echo $cause?->getMessage();
}
```

The nullsafe operator `?->` skips the call when no cause exists.